A design system in Claude, the reusable record of a brand's colors, type and components, can be created, used and shared with specific people by anyone who has access to the feature. Two actions are more restricted: sharing a design system with the whole organization and making it the default both take an owner of the organization. Design systems are in beta on Pro, Max, Ultra, Team and Enterprise plans and aren't on the Free plan.